The Feature Factory project kept producing results during the 35 sessions in which its MCP server, the component supplying Twilio API tools, was broken. Twilio's Michael Carpenter said that in that period he and Claude Code built 8 validated use cases, documented 31 architectural decisions, created 7 specialized subagents and published an npm package. He concluded that Claude Code is less a tool executor than a "cognitive amplifier." He also noted that the tools help: once they worked, deep validation caught bugs that manual testing never would have found.